**How to sign in to a website through Claude Duet**

Claude Duet is Anthropic's agent that does work on a user's behalf, including in a cloud browser. When a site asks it for a password, there are two ways to supply one: 1Password, or a sign-in form inside the Claude app.

**With 1Password**

1. Claude Duet asks for a credential.
2. Approve that request in 1Password.
3. The credential goes to the browser without passing through the model.

**With the sign-in form**

1. Confirm where the form appeared. The real one shows up only inside the app, during a sign-in you asked for. It never arrives as a link, a text message, an email, or a website other than claude.ai. Anthropic says that anything resembling Claude Duet that asks for your password elsewhere is not legitimate.
2. Type the password into the form. It is encrypted on your device with a single-use key that exists only on Anthropic's secure cloud browser machine, for that one use.
3. The form passes the encrypted password unopened to the browser, which types it into the site. Anthropic designed the form so that the model doesn't see the password and can't save or repeat it.

**If you are tempted to type the password into the page yourself**

Claude Duet lets you take control of its browser, and the browser is designed to hide password and card number fields from Claude. Websites are built differently, though, and it may not recognize every such field. Anthropic calls the sign-in form the best way to enter a password when it appears, because it is designed to keep credentials concealed. If you do fill in a page by hand, click "submit" or clear the sensitive details before you hand back control or step away.